Picture a batch job on Claude Managed Agents (beta) that starts many sessions and later retrieves each one. Retrieval gets twice the room of creation. Calls like `client.beta.sessions.retrieve` fall under a cap of 600 requests per minute for the organization, while calls like `client.beta.sessions.create` fall under a cap of 300 per minute. The same split covers Agents and Vaults, and neither cap comes with a listed max-concurrent limit. The two groups are "create operations" (300) and "all other operations" (600).